Claude Code plugins are custom collections of slash commands, agents, MCP (Model Context Protocol) servers, and hooks that install with a single command. Anthropic announced support for them on October 9, 2025, in an article titled "Customize Claude Code with plugins." At launch the feature was in public beta, and it was open to all Claude Code users.